**From the Chrome side panel to desktop**

The Claude in Chrome side panel can be the starting point for a task that continues elsewhere. With Claude Cowork in the cloud, a user looking at a dashboard can start a task in the side panel, then pick up the same session on desktop to work with the downloaded files. The side panel is on all paid plans; Enterprise owners need to enable Claude in Chrome and Cowork in the cloud.